**Where an interactive interface can sit in Claude**

Embedded in the chat as a card, embedded as a carousel, opened in a panel next to the conversation, or expanded to full screen: these are the places Claude can show an MCP App, and they are known as its display modes. Developers choose among them by content, because every placement fits different material and has its own limits. The side panel placement depends on the organization and conversation, since some do not have it.